The developer of a map-tile generator for a hiking app searches for a flag that labels a tool "slow" in its definition and finds none.

Async tools on the Claude API have no such marker. A custom tool call becomes async when the application answers it with a running result, a `tool_result` with `"status": "running"`, and sends the output later. The decision is made call by call. Possible policies include:

- Answer each call of the tile generator with a running result.
- Start the work, and send a running result only if it's still unfinished after a few seconds.
- Add an input of your own, such as `run_in_background`, and let Claude choose.

Under the third policy, a call might look like this:

```json
{ "type": "tool_use", "id": "toolu_01", "name": "generate_tiles", "input": { "region": "north", "run_in_background": true } }
```

The application reads that input and acts on it.